Not every Enterprise Frontier Safeguards (EFS) workspace on Claude Platform can be finished through the Admin API. One reason to move to the Claude Console appears only after the create request has been sent, in what the request returns. If that value is `baa_confirmation_required`, the Organization Admin leaves the API route and makes the EFS workspace from the Console's Workspaces page instead.